**Q: A note in the holdings list I pasted starts with a minus sign. Will the Excel export from the rebalance review turn it into a formula?**

A: The skill's instructions say it must not. For the Excel export of the draft rebalance plan, the portfolio-rebalance-review skill in Anthropic's Claude for Financial Advisors plugin covers any cell whose text begins with `=`, `+`, `-` or `@`, meaning a security name or note taken from a pasted or uploaded holdings list. Such a cell is written as a text cell and never as a formula. The skill names two ways to do this: a leading apostrophe, or the explicit string type of the writer that produces the file.